If a design depends on budgeting Claude's work on a task, Amazon Bedrock cannot be the platform, since the capability is missing there. Four alternatives offer it in beta: Microsoft Foundry, Vertex AI, the Anthropic-operated Claude Platform on AWS and the Claude API. The feature is named task budgets, and a request enables it with the beta header `task-budgets-2026-03-13`.